**Archive a Memory Store with curl on api.anthropic.com**

Archive a Memory Store is a beta Claude API endpoint that curl can call with a bodiless POST. The request declares `Content-Length: 0`, sends the version and beta headers, and authenticates with the API key as a bearer token. `$MEMORY_STORE_ID` is the `memstore_...` ID of the store, a named container for agent memories. Running the command archives the store, and there is no undoing it.

```bash
curl https://api.anthropic.com/v1/memory_stores/$MEMORY_STORE_ID/archive \
    -X POST \
    -H 'Content-Length: 0' \
    -H 'anthropic-version: 2026-10-21' \
    -H 'anthropic-beta: agent-memory-2026-07-22' \
    -H "Authorization: Bearer $ANTHROPIC_API_KEY"
```